Vision and PDF Support are the two Claude API features for sending images and PDF documents as input. Both come with limits. For Vision, the documented topics are the supported image formats, size limits, and resolution and token cost, found at `https://platform.claude.com/docs/en/build-with-claude/vision.md`. For PDF Support, the topics are PDF handling capabilities and limits, found at `https://platform.claude.com/docs/en/build-with-claude/pdf-support.md`.